**Q: Why wouldn't my MCP server's elicitation link just point straight at the provider's authorize page?**

The non-normative third-party authorization example in the Model Context Protocol 2026-07-28 specification adds a stop first. Its URL mode elicitation request, which asks the client to open a web address for the user, points to a connect route on the MCP server itself, `https://mcp.example.com/connect?...`. When the browser loads that route, the server confirms that the user is logged into the MCP server or the MCP authorization server, and that the elicitation user matches the session user. Only then does it redirect the browser to the third-party authorization endpoint.

An attacker could pass an elicitation URL to a victim, so the server MUST verify who opened it before accepting information.